Seeing only a count of problems after Claude edits a file is the normal behavior of Claude Code with a code intelligence plugin. For files that the plugin's language server handles, the terminal conversation shows a single summary line under the edit:

```
Found N new diagnostic issues in M files (ctrl+o to expand)
```

Claude receives the errors and warnings that the server reports, while your view stays limited to that line. The shortcut for reading the issues themselves is **Ctrl+O**.